`claims.email` sits next to `claims.sub` in an Anthropic federation rule and adds a second requirement for Google Cloud workloads that reach the Claude API through Workload Identity Federation (WIF). With both fields set, a Google identity token has to carry the expected stable numeric ID and the expected readable service account address.

```json
"claims": {
  "sub": "104892101234567890123",
  "email": "inference-worker@my-project.iam.gserviceaccount.com"
}
```

The token includes `email` when the workload requests it from the metadata server with `format=full`. A missing `email` claim is the most common Google Cloud-side cause of a failed exchange.